**Machine profile and user profile for Claude Desktop on macOS**

A machine profile is a `.mobileconfig` profile that an MDM installs for the whole Mac, and a user profile is one that it installs for a single user account. Some MDM products label the same two kinds computer level and user level. When an MDM delivers a Claude Desktop profile, the settings arrive in the macOS Managed Preferences locations automatically, and the app reads them from there.